**Q: Voyage AI Python client: which method goes with which kind of model?**

Voyage AI makes rerankers plus four kinds of embedding model: general-purpose, multimodal, contextualized, and domain-specific. The methods line up like this:

- Text embedding models use `embed()`.
- Multimodal models, such as `voyage-multimodal-3.5`, use `multimodal_embed()` instead of `embed()`.
- Contextualized chunk models, such as `voyage-context-4`, use `contextualized_embed()` instead of `embed()`.
- Rerankers, such as `rerank-3`, use `rerank()`. They take a query and a list of documents and return the documents ranked by relevance.

Here is the text case with the `voyageai` Python package, which reads the `VOYAGE_API_KEY` environment variable automatically:

```python
import voyageai

vo = voyageai.Client()
texts = ["How to reset a router", "How to bake bread"]
result = vo.embed(texts, model="voyage-4", input_type="document")
```